# Decision guide: does the law-student flashcards skill fit your situation?

The flashcards skill (`/law-student:flashcards`) in the law-student plugin of Anthropic's claude-for-legal repository generates and drills cards for memorizing legal rules. It states its limits openly, and they settle when to use it.

**If you already study with Anki or have another flashcard habit,** keep it. The skill says it is no replacement for Anki. It is meant for the times you are in chat and want to drill without switching apps.

**If your deck for a subject runs past 500 cards,** expect the storage to be a poor fit. Each subject gets one markdown file at `flashcards/[subject]/cards.md`, and every card holds its bucket (its progress stage) and review metadata inline. The skill considers that fine for typical law school decks and not optimal for very large ones.

**If you need an exact number of cards,** you may get fewer. Claude is instructed not to invent cards to reach a target. When your outline or notes support only 8 confident cards, the deck has 8. The skill holds that padding with guesses tagged `[VERIFY]`, the flag for a rule you must confirm yourself, is worse than a smaller deck.

**If you want something to make you study,** look elsewhere. Missed review days compound, the skill only shows what is due, and the choice to drill remains yours.

**If you haven't learned the rule yet,** study it first. Cards exist for drilling what you have already covered. When a card is consistently wrong, the skill places the problem upstream and points you to `/law-student:socratic-drill` or back to your reading.